The **Anthropic managed** and **Legacy ZDR** (Legacy Zero Data Retention) cards on a workspace's Data retention page in the Claude Console both take the workspace off Enterprise Frontier Safeguards (EFS, in beta). The **Anthropic managed** card has a further possible effect: it can turn Anthropic Human Review back on. When that card can't be selected, change your organization's policy for new workspaces first.